**Briefing: What a Claims Pipeline Receives from the icd10-cm-skill**

Anthropic's icd10-cm-skill, found in the healthcare plugin of the anthropics/healthcare repository, extracts billable ICD-10-CM diagnosis codes from clinical notes. It assumes that Claude's reply goes to a claims pipeline that reads every code string in it, and several of its rules follow from that assumption.

**No working commentary.** Claude is instructed to carry out Steps 1–3 (selecting conditions, fixing specificity and looking up codes) through tool calls only. It writes no explanatory text between searches and no prose comparing candidate codes. The final answer is the only prose, and the code strings it contains are the claim and nothing more.

**Labeled output.** The answer ends with codes on their own labeled lines, which makes the first-listed diagnosis unambiguous. The skill's format example is:

```
First-listed: E11.65
Secondary: I10, Z79.4
```

**Codes as returned.** The ICD-10 Codes connector, which supplies the lookup tools, returns codes in complete form, with 7th characters (A/D/S) and X placeholders for injury codes already in place. Claude is told to copy them without stripping, extending or reformatting, keeping a dot where one was returned and never inserting one. A claims system that needs a different format has to apply it downstream, because the skill does not do that conversion.

**No connector, no codes.** When the connector's tools are missing, the instruction is to halt and tell the user to install or enable the ICD-10 Codes connector. Claude is not to fall back on remembered codes, which the skill identifies as the origin of errors from outdated code sets.